**Q: Can I take the Relative Scale number from the code-modernization plugin's ASSESSMENT.md and use it as our project estimate?**

No. The modernize-assess command defines Relative Scale as a way to rank one system against others, and it gives two figures for that: the index and KSLOC (thousands of source lines of code). The index is a COCOMO figure, taken from `scc` or, without that tool, computed as `2.94 × KSLOC^1.10`. Claude is told to state plainly under that heading that the number is not a timeline or a cost, and to print no person-months, schedule, cost or date. The command's reasoning is that the index assumes human-team productivity, and that human-team timelines and budgets are invalid for agentic modernization.